Canned replies registered with `pytest-httpx` no longer match anything in the tests for a wedding-seating planner that uses Claude. The change followed a move to the `anthropic` Python SDK 1.x, whose requests go through `httpx2` while the mock patches `httpx`.

Calling `httpx2.alias_httpx()` makes `import httpx` resolve to `httpx2`, but it must run before `pytest-httpx`, `respx` or the test modules load. An early pytest plugin achieves that:

```python
# tests/_alias_httpx.py
import httpx2

httpx2.alias_httpx()
```

```toml
# pyproject.toml
[tool.pytest.ini_options]
addopts = "-p tests._alias_httpx"
pythonpath = ["."]
```

If `addopts` already has a value, `-p tests._alias_httpx` is merged into it rather than replacing it. Projects that configure pytest in `pytest.ini`, `setup.cfg` or `tox.ini` use the equivalent settings there, and the same plugin serves `respx`.